One connector and three skills make up the package for working with Vietnam's eno.vn marketplace from Claude Code. Conversations and price offers fall to chat-and-offers, rental searches to find-a-rental, and shop management to sell-on-eno, while the link to the site itself comes from the "Eno Vn" connector. Together they form the contents of the Eno.vn plugin.